**Why is `session_id` null on my new Claude Managed Agents dream, and what is that field for?**

It is null in the create response, where the dream is still `pending`. A dream is the research preview job that curates a memory store from past transcripts, and its pipeline runs inside a session. Once the status is `running`, `session_id` identifies that underlying session (the field is `sessionId` in Java, `sessionID` in PHP, and `SessionID` in C# and Go).

Stream that session's events to see in real time what the dream is reading and writing. If you miss the live run, you can still read it later: when the dream reaches a terminal state (`completed`, `failed` or `canceled`), the session is archived rather than deleted, and its transcript stays available.